**Q: We use custom roles on Claude Enterprise. I figured granting "Projects (beta)" would be enough for the new projects. Is it?**

No, that is one of six. For the new version of Claude projects, in public beta, an Enterprise user with a custom role needs all of these capabilities:

- Projects (beta)
- Chat
- Code execution and file creation
- Chat and Cowork unified
- Claude Code
- Claude Code cloud sessions

Compare each custom role against the full set. Role capabilities are separate from the organization-level switch: on Enterprise, Projects also stays off during beta until an Owner, a Primary Owner, or a user whose custom role has Owner access turns it on.